`inference.credentials.exchange` defines how a self-hosted Claude Managed Agents server (supplier `oauth_exchange`) swaps a signed assertion for a model gateway token. An exchange requires `token_url` and `grant_type`. The optional keys include `scope` for space-separated scopes, `encoding` (`form` by default, or `multipart`), and two file-only maps: `params`, holding up to 16 extra parameters, and `headers`, whose values must all be quoted.

```yaml
inference:
  credentials:
    exchange:
      token_url: https://idp.example.com/token
      grant_type: urn:ietf:params:oauth:grant-type:jwt-bearer
      encoding: multipart
```